**The mode dropdown in cloud sessions**

The mode dropdown sets the permission mode of a Claude Code cloud session, which is a session running on cloud infrastructure. It is available at two moments: when you create the session, and later while the session is running, so the first choice can be changed. This applies to cloud sessions outside Projects, the feature in which Claude starts and keeps track of many cloud sessions for one body of work.